Scheduled deployments and webhooks handle starting work and reporting on it in Claude Managed Agents. A scheduled deployment runs an agent on a cron schedule, with the result that the agent starts sessions by itself. Webhooks are notifications sent to your HTTPS endpoint when events happen in your Managed Agents resources. A change in a session's status is one example of such an event.